**A credential for our claude.ai research preview MCP tunnel got out. What on the tunnel's page should I look at to pick the response?**

*I was going to write "if badge says Beta, do X" in our runbook.*

Don't key the runbook on the **Beta** badge. The badge tells you to use the research preview procedures, but it doesn't choose among them. For a research preview MCP tunnel in claude.ai, the banner or token on the tunnel's page decides:

- The banner "This is a beta tunnel" leads to steps that archive the tunnel permanently.
- The text "Use connect tokens for this tunnel", or a **Beta token**, leads to a separate set of steps.

An Owner or Primary Owner finds the page under **Organization settings > Tunnels**.